Last week an operations analyst uploaded a dozen address labels. Today she has 142 and wonders whether they can all go up in one request.

According to the tres-import-contacts skill in the TRES Finance plugin for Claude Code, the TRES API has no bulk endpoint for contacts, so each name and each set of tags needs its own call. The skill chooses its pace by the size of the import. With fewer than 20 contacts, it fires all name mutations in parallel and then all tag mutations in parallel, which the skill describes as fast and safe. Larger imports run in batches of 10 parallel calls to avoid overwhelming the API.

Her 142 contacts fall in the larger group, so they go out in batches of 10, and progress is shown every 25 contacts with a line such as "Imported 25/142...".